**Wain Kellum's first advice to CEOs**

Wain Kellum, CEO of the digital asset management company Canto, was asked by Anthropic what he would tell another CEO about where to begin with AI transformation. His first piece of advice in the "Voice of the CEO" interview was: "Start by becoming a builder yourself, because you can't lead a change you haven't felt." Kellum, a non-engineer, had built and shipped his own app using tools including Claude Design and Claude Code before asking Canto to work differently.